# Briefing: enterprise readiness in Anthropic's Founder's Playbook

**Context.** Anthropic's Founder's Playbook for AI-native startups says that at the Scale stage, as a company grows from one market to many, buyers need reassurance that both the product and the organization can be trusted as long-term infrastructure. Technical work around the codebase joins the work inside it.

**Written infrastructure comes first.** The opening step is to convert institutional knowledge into a system that scales. Claude drafts and maintains the materials enterprise procurement expects to see, among them product documentation, support playbooks and service level agreements (SLAs).

**Engineering runs in parallel.** The founder directs Claude Code to audit and harden the codebase against the specific reliability and security standards in enterprise contracts. Claude Code also builds what Discord-based community support never had to provide: logging, monitoring, incident response tooling and an observability layer that makes SLAs enforceable.

**Operations follow.** Day-to-day enterprise support goes to Claude Cowork, which routes tickets, runs escalation workflows, tracks renewals, updates documentation when the product changes and keeps up customer success reporting cadences. According to the playbook, the three tools together give a small team the support posture of a much larger organization, "which is exactly what signing a multi-year enterprise contract requires you to demonstrate."

**Recommended exercise.** The founder picks the three most demanding prospects, or three ideal customers they would love to sign, and asks Claude for a gap analysis. It should answer two questions: what documentation, SLAs and support infrastructure would each account's procurement team expect before signing a multi-year contract, and where does the startup currently fall short? The result sets the order of technical and documentation work across Claude Code and Claude Cowork.